**`additionalContext` in Claude Code hooks**

`additionalContext` is a field in a Claude Code hook's JSON output that carries a string into Claude's context window. Claude Code wraps the string in a system reminder and places it in the conversation at the point where the hook fired. Claude reads that reminder on the next model request. The interface doesn't display it as a chat message.